**Q: A teammate's Python code caps Claude's tool runner with `max_iterations`. Same name in Go? What about Java?**

The setting is the same, but the spelling changes by SDK. The tool runner (beta) is the Claude SDK helper that runs tools and sends results back to Claude in a loop, and its iteration cap is called `max_iterations`, with these variants:

| SDK | Spelling |
|---|---|
| Go | `MaxIterations` |
| Java | `.maxIterations()` |
| C# | `maxIterations` |
| PHP | `maxIterations` |

For Go you capitalize the first letter, and for Java you call `.maxIterations()`. The cap is optional. With it set, the runner stops on reaching it, even if Claude is still requesting tools. Left unset, the runner loops until Claude returns a message without a tool use or your code exits with `break`.